`xlsx`, `docx`, `pptx` and `pdf` are the prebuilt skills in Claude Managed Agents, each suited to jobs that produce that kind of artifact. Skills are part of the agent config, and custom ones are referenced by `skill_id`. The limit is 500 skills per session, and prebuilt and custom skills count toward that single total together.